Handling `end_turn`, the most common Claude Messages API stop reason, takes a few lines in the Python SDK. The value means natural completion, so the code prints each text block. This sample doesn't wait for async tool calls that are still running when the turn ends.

```python
client = anthropic.Anthropic()

response = client.messages.create(
    model="claude-opus-5-6",
    max_tokens=1024,
    messages=[{"role": "user", "content": "Hello!"}],
)
if response.stop_reason == "end_turn":
    for block in response.content:
        if block.type == "text":
            print(block.text)
```